**A vendor gave me a client secret, and I have a GitHub token lying around too. Both go in as Claude Tag Bundle credentials, correct?**

Neither does. The way a service authenticates decides how you connect it to a Claude Tag Bundle:

- **API key, password or private key:** add a Bundle credential.
- **Another method, such as an OAuth sign-in or a client secret:** add a connector to the Bundle in claude.ai.
- **No credential at all:** allow the service's host.
- **GitHub:** add repositories to the Bundle.

Your vendor's client secret therefore calls for a connector, and GitHub access comes from adding repositories. Only the first case uses the credential calls of the Claude Tag API, which is in beta and open to Claude Enterprise organizations only.